No webhook or download code, zero download bandwidth costs and direct storage while the recording is in progress are three benefits claimed for one Zoom Video SDK recording feature. The first of these follows from a setup that is config-only. The Zoom plugin's `build-zoom-video-sdk-app` skill in anthropics/knowledge-work-plugins lists them as the key benefits of having Zoom save cloud recordings straight to the customer's Amazon S3 bucket, a feature named Bring Your Own Storage (BYOS).